**Following a Claude project's lifecycle in the Compliance API**

To trace when a Claude project was created, archived or deleted, look through the activities from the Claude Compliance API endpoint `GET /v1/compliance/activities`. The project's tagged ID, which looks like "claude_proj_01HX...", is given in the `claude_project_id` field of each record. Creation is logged under the type `claude_project_created`, archiving under `claude_project_archived`, and deletion under `claude_project_deleted`.